Before nudging an agent or queuing its next rubric-graded outcome, a Claude Managed Agents (beta) client should check why the session stopped. If the session hit its budget or needs something from the client, it takes settle events only, and both a `user.message` meant to steer and a follow-up `user.define_outcome` fail with HTTP 400. The steering message usually does succeed while the session awaits the client, provided async tools are in use. The two stop reasons to look for are `budget_reached` and `requires_action`.